# On-call runbook: removing a project in the new projects experience

**Scope.** This runbook covers the Compliance API for Claude Enterprise organizations and projects whose `is_coordinated` field is `true`. Such a project is one ongoing conversation in which Claude coordinates work, and it holds remote sessions instead of chats. Use a Compliance Access Key with `read:compliance_user_data` and `delete:compliance_user_data`. A successful delete cannot be reversed.

**What gets removed.** Delete project takes the project, its remote sessions, its attachments, and the memory Claude keeps for it, and it stops any running session. If only one attachment has to go, call Delete file with that file's current ID instead, after exporting the file if you need it. Either way, the API stops returning the deleted item, and the stored content is then erased. Some content can still remain.

**1. Export.** Save what you need from the project's sessions, its attachments, and the owner's chats. The session list may miss some older sessions, which the delete can remove anyway.

**2. Delete.** Call Delete project and route on the result:

- 200: the project is gone.
- 403: organization settings refused the delete.
- 409: sessions are blocking the delete.
- Timeout, 429, or 5xx: treat it as a partial delete and follow the retry rules.

**3. Confirm.** When the final call ended in anything but 200, call Get project details with a key that has the read scope and covers the project's organization. Record one of three outcomes:

- *Still present:* the project came back in the response.
- *Usually gone:* you got a 404, and a read such as List projects had returned the project just before the delete.
- *Unknown:* you got a 403, or a 404 without that earlier read.